**Telling a new SSH host from a changed SSH key in marketplace errors**

Two SSH host key situations can stop Claude Code from cloning a plugin marketplace, the catalog it installs plugins from, and each has its own hint. A host you have never connected to produces the `known_hosts` message and suggests `ssh -T git@<host>`. A host whose key is no longer the same gets a suggestion of `ssh-keygen -R <host>`. In that second case, the line in the failed clone reads `SSH host key has changed`.